**Where is it decided that `run_tests` is the async one?**

*I compared the two custom tools in Anthropic's async tool loop example for the Claude API and can't spot what makes one of them async. What am I overlooking?*

You're looking in the definition, and the decision lives in the loop. This is all that the Python example declares:

```python
{
    "name": "run_tests",
    "description": "Run the test suite of one package. A run takes minutes.",
    "input_schema": {
        "type": "object",
        "properties": {
            "package": {"type": "string", "description": "The name of the package"}
        },
        "required": ["package"],
    },
}
```

Apart from the description's remark that a run takes minutes, nothing marks the tool as async. When Claude calls `run_tests`, the program's own code starts the work in the background and answers with a `tool_result` that has `"status": "running"`.